A sales team may need to assemble and enrich a list of leads, narrow a broad CRM segment into a targeted list, and prepare tailored content for cold calls or email campaigns. The AI-powered platform Clay has a feature for each step, according to Anthropic's case study. Segments are refined by its data organization feature, outreach content comes from its personalized message generation, and lead lists are built and enriched with help from its AI research agent, which is called Claygent.